**Does managed-only permission mode fully contain sandboxed shell commands?**

*We set `allowManagedPermissionRulesOnly` and turned on the Claude Code sandbox. So developers' allow rules can't affect what shell commands touch anymore, right?*

Not entirely. While the sandbox is on, two kinds of allow rule written by a developer can still have an effect: `Edit` rules and `WebFetch(domain:...)` rules. If they sit in user, project, local or `--settings` files, they can widen the places shell commands may write to and the places they may connect to, even with `allowManagedPermissionRulesOnly` set to `true`.

That key limits which permission rules from developers' settings apply, but it doesn't close this sandbox route. Look separately at which sandbox settings you can lock so developers can't change them.